**Q: Checking my understanding of SMART v2 scopes: `patient/*.rs` still only reaches the current patient's data, even with the wildcard. Right?**

Right. In SMART v2, the current SMART on FHIR scope syntax, the wildcard widens the resource types but the `patient` context still applies, so `patient/*.rs` grants read and search on all resources for the current patient. The narrower `patient/Observation.rs` grants read and search on that patient's Observations.

The `smart-auth.md` reference in the `fhir-developer` skill of Anthropic's Claude for Healthcare plugin also shows how the other contexts behave. `user/Encounter.cruds` grants full CRUD (create, read, update, delete) plus search on the Encounters that the user can access. `system/*.rs` lets a backend service read and search all resources.